A bookkeeper at a bicycle repair shop is going through an old Claude automation and finds steps about company details and bringing in transactions. He wants to confirm that the names he sees belong to the accounting connection that is being phased out.

The tool list for the "[Retiring] Intuit QuickBooks" connector includes four matching names. Two refer to company and profile information: `company-info` and `quickbooks-profile-info-update`. Two refer to importing: `quickbooks-transaction-import` and `quickbooks-import-status`.

If his automation relies on these tools from the retiring connector, it belongs in his migration. The connector will be removed from the directory on Dec 22, 2026, and will stop working in January 2027. Its listing says to connect "Intuit QuickBooks", migrate automations and skills, and then disconnect the old connector.